**Q: New to this. If I use Claude Code's auto mode on my Terraform project, can it tear down my infrastructure while I'm away?**

Not by default. Auto mode has a classifier model review Claude's actions, and it blocks the destroy commands of four infrastructure-as-code (IaC) tools:

```bash
terraform destroy
pulumi destroy
cdk destroy
terragrunt destroy
```

The block isn't limited to the word "destroy". Applying a plan that destroys resources is stopped as well. The classifier also blocks applying infrastructure changes to a protected IaC scope, and draining and removing cluster nodes. Protected IaC scopes depend on your auto mode environment entries, which you can narrow to the concrete names you use.